A study coordinator at a children's hospital is preparing a trial that enrolls both teenagers and adults and may also store blood samples. She needs to know which agreement papers the protocol should name. Section 10.1, Informed Consent Process, of Anthropic's clinical-trial-protocol skill (anthropics/healthcare repository) lists them.

Adults receive an informed consent form (ICF). Minors under 18 years give assent. Optional consents cover future use of specimens or data and genetic research, so her stored samples fall under an optional consent.

The skill also names the compliance references for consent: 21 CFR Part 50, ICH-GCP E6(R2), institutional review board (IRB) requirements, and HIPAA Authorization for US studies. Its README cautions that a generated protocol is preliminary and does not constitute FDA or IRB determination or approval.